Whichever distribution the operator works on, the CA for a manually provisioned MCP tunnel (research preview on Claude Platform) has to meet the same certificate requirements. Relying on `openssl.cnf` defaults is avoided by naming each extension: `basicConstraints=critical,CA:TRUE`, `keyUsage=critical,keyCertSign,cRLSign` and `subjectKeyIdentifier=hash`. Each one goes in its own `-addext` flag appended to `openssl req -x509 -newkey rsa:2048 -nodes -keyout data/ca.key -out data/ca.crt -days 3650 -subj "/CN=mcp-tunnel-ca"`, the command that produces the self-signed CA.